A logistics company's planning agent runs on Opus 4.6 and sits at about 400K tokens, well short of the 1M-token window that Opus 4.6 and Sonnet 4.6 provide. The operations developer asks whether trimming is pointless with so much room left.

Trimming still pays. Context rot, the decline in accurate recall as the number of tokens in the window grows, and prefill latency both scale with how much is in the window, not with the window's limit. A distant hard limit does not make 400K tokens cheaper to carry.

The Claude API offers first-party ways to keep the working set lean. Tool-result clearing drops old, re-fetchable tool output, compaction summarizes long conversation at some cost in detail, and the memory tool holds notes outside active context. The first two are `context_management` edits, enabled through betas in the Claude Cookbook's March 20, 2026 demo. If stale shipment lookups dominate, clearing is the one to test first.